Idempotency, in the Zoom plugin's guide "Automatic Skill Chaining: REST API + Webhooks" (anthropics/knowledge-work-plugins), means deduplicating Zoom webhook events so that a repeated event is not processed twice. The guide offers two keys for this. One is the single field `event_id`. The other is a composite key built from three fields together:

```text
(event, event_ts, meeting_uuid)
```

Either key satisfies the guide's idempotency minimum, which is one of its four failure-handling minimums.